**I'm adding a federation issuer and rule to our Terraform config. Which kind of API key should I generate for that?**

Neither of the usual kinds will work. On the Claude API, the Anthropic Terraform provider needs an `org:admin` token for these five resource types:

- `anthropic_service_account`
- `anthropic_workspace_service_account`
- `anthropic_federation_issuer`
- `anthropic_federation_rule`
- `anthropic_federation_rule_workspace`

You get such a token from a federation profile whose rule has the `org:admin` scope, or from a login made with `--scope org:admin`. An Admin API key isn't accepted by these endpoints, and neither is a workspace-scoped Developer API key. Even `org:admin` has limits: managing a federation rule that itself grants `org:admin` needs the Claude Console.